# Briefing for Reviewing Counsel: What the Demand Triage Does and Does Not Settle

**Subject.** The demand-received skill in the Litigation Counsel (litigation-legal) plugin of Anthropic's claude-for-legal GitHub repository triages an inbound demand letter. It pulls out the letter's fields, compares it with the matter portfolio, assesses its merit, and sets out response options with a recommendation. Where escalation is warranted, it passes the work to `matter-intake` or `demand-intake`.

**The merit assessment is not a legal opinion.** The skill calls it a structured read, and it addresses these questions:

- Do the alleged facts line up with what the company knows, and where is the disconnect?
- Do the cited provisions and statutes actually apply?
- What would the sender's story be in court, and what are the company's likely defenses?
- Is the amount demanded proportionate to what a court would award if the sender won?
- Is the sender credibly prepared to sue, does it have the capacity, and is it a repeat-litigant adversary?

**Citations remain for the lawyer to check.** On the legal basis, Claude is instructed to flag the cited provisions and statutes for the user's verification. It is told not to attempt to validate the law autonomously.

**A settlement label is not taken at face value.** The skill's position is that protection for settlement communications arises from conduct and context, and that labeling alone does not supply it. The relevant protection is FRE 408 (Federal Rule of Evidence 408) in federal court and the state equivalent elsewhere, and Claude is told to research whichever applies in the forum. The triage captures two items: any label on the demand, and a first-pass read of whether its substance is in fact a compromise discussion.